**We don't run Helm installs here, everything goes out through `kubectl apply`. Can I just grab a setup token for the Claude Enterprise MCP tunnel stack and go?**

No. Deploying the tunnel stack with `kubectl apply` calls for your own certificates, and the same holds for Kustomize. Supplying only a certificate authority (CA) isn't enough for these two methods: they require your own server certificate for the stack's proxy. In practice, you create the CA, an Owner or Primary Owner adds it in claude.ai, and you issue the server certificate. The CA key stays in your own certificate system, and checking and renewing the server certificate falls to you. The stack needs a connect token, with no setup token.